**Briefing: the Infrahub plugin for Claude Code**

Infrahub is the name of a plugin for Claude Code. Its listing appears in the Claude plugin marketplace on claude.com, at https://claude.com/marketplace/plugins/infrahub. The listing states the plugin's purpose in one line: "A Claude Code plugin to support developing on top of Infrahub."

The word Infrahub does two jobs in that description. It is the title under which the plugin is listed, and it is also the name of the thing that developers build on. The plugin is the part that works with Claude Code, and its role is to help with development on top of Infrahub.

According to the listing, the plugin includes skills for ten areas, given in this order:

1. Schemas
2. Objects
3. Checks
4. Generators
5. Transforms
6. Menus
7. Data analysis
8. Repo auditing
9. Concept teaching
10. Ecosystem issue reporting

The first six areas are named as things, running from schemas through menus. The last four are named as activities: analyzing data, auditing a repo, teaching concepts and reporting issues in the ecosystem. All ten belong to the same plugin, so a developer who looks up Infrahub in the Claude plugin marketplace finds schema skills and repo auditing skills described under one entry.